**Why a signed `compaction` block fails on a thread**

A `signature` on a `compaction` block is enough to make the Claude Messages API answer 400 when the same request has `thread`, the parameter for the message threads beta. Setting the `compaction` parameter alongside `thread` fails the same way. Sending the `compact-2026-09-04` beta header is allowed, so it doesn't have to be stripped from threaded requests. The parameter, the signature, and that header all belong to one feature that threads don't support, compaction on demand, which is the sole source of such signatures.